**`--load-connections <n>`**

`--load-connections <n>` makes an MCP Inspector load run open `n` independent connections, each with the same transport, headers and OAuth. Without it, every call shares one connection, so the run shows how the server handles concurrent requests on a single session. Extra sessions expose per-session state, session setup cost, connection limits and contention across sessions. The flag works over HTTP and SSE only. Asking for more than one connection over stdio exits `1` (`load_flag_conflict`), because each connection would launch its own server process, testing `n` isolated servers.